# Deciding on server-side Auto mode checks in Claude Desktop on 3P

The boolean key `inferenceGatewayAutoModeServerChecks` appears in the app as **Server-side Auto mode checks** and has been available since version 4.16336.0. It sends session details to your inference provider so that the provider can check risky actions. For Auto mode it is deprecated, and **Allow Auto mode** takes its place.

**If you turn it on.** Auto requests, and Manual requests in the Claude tab, carry two extra items: an `anthropic-beta` value and `safeguards`, which contains session details such as rules, folder paths and a user name. Your gateway has to pass both along without changes, and it has to send back `safeguard_results` and tool-use IDs without changes.

**If you turn it off.** Nothing checks Manual shell commands in the Claude tab. Other risky actions are reviewed by a built-in check, which lasts until Anthropic ends it.

**What changes when the built-in check ends.**

- The apps ignore the off value for those other risky actions. Off will then cover only shell commands outside Auto mode.
- Wherever Auto mode is allowed, other modes can also send the `anthropic-beta` value and `safeguards`, for browser actions.
- A result that the gateway drops can block safe actions.

**Which setting fits which goal.**

| Goal | Action |
| - | - |
| Have the provider check risky actions | Turn the key on and verify that the gateway relays all four items unchanged |
| Keep session details from the provider in Code | Turn off **Allow Auto mode** |
| Recover when messages fail | Turn off both settings and have users restart |